**Python SDK: Claude called my search tool. How do I hand back the hits so it can cite them?**

Return `search_result` blocks as the tool result's content, using types from `anthropic.types`. Build `SearchResultBlockParam` objects with citations enabled, append Claude's turn, append the tool result as a user message, and call the Messages API again. Below, `client` is your `Anthropic()` client, `messages` is the running conversation, and `response` is the reply containing the tool call.

```python
from anthropic.types import (
    TextBlockParam,
    SearchResultBlockParam,
    ToolResultBlockParam,
)

tool_use = next((block for block in response.content if block.type == "tool_use"), None)
if tool_use is not None:
    search_results = [
        SearchResultBlockParam(
            type="search_result",
            source="https://docs.company.com/troubleshooting",
            title="Troubleshooting Guide",
            content=[
                TextBlockParam(
                    type="text",
                    text="If you encounter timeout errors, first check the configuration settings.",
                )
            ],
            citations={"enabled": True},
        )
    ]
    messages.append({"role": "assistant", "content": response.content})
    messages.append(
        {
            "role": "user",
            "content": [
                ToolResultBlockParam(
                    type="tool_result",
                    tool_use_id=tool_use.id,
                    content=search_results,
                )
            ],
        }
    )
    final_response = client.messages.create(
        model="claude-opus-5", max_tokens=1024, messages=messages
    )
```